**Top-level fields of a `BetaManagedAgentsDeployment` example**

`BetaManagedAgentsDeployment` is the object for a Managed Agents deployment, returned by the beta Claude API endpoint Unpause Deployment. Anthropic's example response contains these top-level fields: `id`, `agent`, `archived_at`, `async_tools`, `created_at`, `description`, `environment_id`, `initial_events`, `metadata`, `name`, `paused_reason`, `resources`, `schedule`, `status`, `type`, `updated_at`, `vault_ids` and `budget`. The identifiers shown there start with `depl_` for `id`, `env_` for `environment_id` and `vlt_` for the entry in `vault_ids`.